To let a client skip resending history, the Claude Messages API has to keep three things between turns: the tools, the system prompt and the conversation itself. It holds them in memory only, encrypts them under a key that the server manages, never puts them in durable storage, and deletes them within 1 hour of last use. The feature that works this way, message threads (beta), is not eligible for zero data retention (ZDR). Your use of other ZDR-eligible features is unaffected by it.